**How many tasks fit in a session, and how to single one out**

Fifty is the most scheduled tasks that one Claude Code session can hold at the same time. To pick out a particular task among them, use its identifier, which is 8 characters long. That ID is the value the `CronDelete` tool accepts when cancelling a session-scoped scheduled task.